**Handling a refusal that brings no token**

Sailors use a passage-planning assistant that calls server tools through the Claude Messages API. Its Python retry code assumes that every refusal comes with a discount token for the second model, and it breaks whenever that value is empty.

With fallback credit, a beta feature, some refusals have no token, so the code must cope with both cases. In the Python SDK, `anthropic.omit` drops the parameter when nothing is there:

```python
def send(model, messages, token=None):
    return client.beta.messages.create(
        model=model,
        max_tokens=1024,
        cache_control={"type": "ephemeral"},
        messages=messages,
        fallback_credit_token=token or anthropic.omit,
        betas=["fallback-credit-2026-07-01"],
    )
```

Pass `response.stop_details.fallback_credit_token` as `token` on the retry. Because this assistant depends on server tools, its developer should account for one risk: a retry sent without a token can run those tools a second time and bill for them again.